**Q: I've been poking around the reg-feed-watcher setup and wondered about the French, German and EU-level data protection authorities. How solid are their feeds?**

They vary. The Regulatory Source Catalog in Anthropic's claude-for-legal regulatory-legal plugin lists France's CNIL at `https://www.cnil.fr/en/rss.xml`, covering the French data protection authority's (DPA's) decisions, guidance and sanctions. It says to verify that feed before relying on it, since third-party indexes only suggest that it exists. Germany's federal DPA, the BfDI, is listed as an HTML page for which no public RSS was located. The EDPS, the EU-institutional DPA, is listed as HTML with an RSS option. None of the three needs authentication for the reg-feed-watcher skill, and the catalog's URLs were verified as of May 2026.